Answers that go beyond Claude's knowledge cutoff, complete with cited sources, have to be enabled per request in the Messages API. Say a sports app wants current scores, a ceiling on the number of searches and results from chosen domains. The ceiling is `max_uses`, the domains go in domain lists, and `user_location` is also available. All three settings belong in a single place, the `web_search` tool that the developer adds to the request's `tools`.